Tomás manages paid media for a furniture company. Before linking the company's advertising accounts to a chat assistant, he wants to see by name which tools touch accounts and campaigns. He is looking at the AdWhispr Ads plugin for Claude, which launches campaigns on Google, TikTok, and Meta from chat.

Its account and campaign tools include:

```
connect_ad_account
list_ad_accounts
get_account_performance
launch_campaign
launch_search_campaign
launch_pmax_campaign
launch_meta_ad
launch_tiktok_campaign
clone_tiktok_ad
launch_cloned_ad
list_campaigns
pause_campaign
```

Three names refer to accounts: `connect_ad_account`, `list_ad_accounts`, and `get_account_performance`. Six begin with `launch_`, and the remaining three are `clone_tiktok_ad`, `list_campaigns`, and `pause_campaign`. According to the AdWhispr Ads listing, every campaign is created paused with a preview-and-confirm step, so nothing spends until the user explicitly resumes it.